Four teammates on a tool-lending library's reservation agent each hold a different kind of access, and they want to know whose will let Terraform create the agent and its environment. For Claude Managed Agents resources on the Claude API, the beta `anthropics/anthropic` Terraform provider needs a credential that acts in a single workspace.

Without an API key, two things qualify: a plain `ant auth login` at a terminal, or a Workload Identity Federation profile with the `workspace:developer` scope. With an API key, the last-resort choice, a workspace-scoped key works as it is. A key with no workspace scope (not an Admin API key) works from provider 0.2.0 once the block names the workspace:

```hcl
provider "anthropic" {
  organization_id = var.organization_id
  workspace_id    = var.workspace_id
}
```

Both variables must be declared. For the other credentials `workspace_id` is optional and selects nothing; the provider stops if it differs from the credential's workspace.